Removing a Smart Reports template is permanent, yet it leaves intact any Smart Report (aggregate usage analysis) that was previously started from that template. Organization admins are the ones who save, edit and delete these templates. In the output of the Claude API's `GET /v1/compliance/activities`, a deletion is `claude_insights_report_template_deleted`, a newly saved template is `claude_insights_report_template_created`, and saved edits are `claude_insights_report_template_updated`.